**If I set `eager_input_streaming` on a Claude API tool, won't I just get a flood of tiny chopped-up word pieces?**

Usually the opposite happens. Setting `eager_input_streaming` to `true` on a user-defined tool in a streaming request enables fine-grained tool streaming. Its fragments are typically longer than those of standard buffered streaming, and they break in the middle of a word less often.

Timing is the other difference. Buffered streaming waits for a parameter value to be finished and validated, whereas fine-grained fragments begin arriving as soon as Claude starts the parameter. Joined in order, they form the full tool input, so a long poem being written to a file shows up piece by piece. Strict tools can differ: their input may come in larger parts or all at once at the end of the call.